**I found the `experimental-claude-tag-2026-10-21` header. If I send it, can I script Claude's Slack settings even though my company isn't on Claude Enterprise?**

Sending the header isn't enough. The Claude Tag API, the beta API that changes and audits Claude Tag's settings for Slack channels and workspaces, is available only to Claude Enterprise organizations.

Inside an Enterprise organization, that beta header goes on every request, and the SDK and the `ant` CLI send it for you. You also need Claude Tag set up with at least one Slack workspace or Enterprise Grid, and an Enterprise Admin API key with the `read:claude_tag` scope, plus `write:claude_tag` for changes. An organization with a restricted compliance configuration, such as zero data retention, can send only `GET` and `DELETE` requests.